**Q: New to this. When people and AI agents share a team at Slack, who does what?**

The work moves back and forth between them. Anthropic's article on Slack's human-agent teams describes the core rhythm as a cycle of handoffs. Agents powered by Claude in Slack handle the production work, which the article lists as drafting, summarizing, monitoring and preparing, and they pass the results to a person. That person reviews, decides and redirects. The work then returns to the agents, which carry out the next step. At the end of each loop, humans review and make decisions based on what the agent did.